**Where `mcp-tunnels-2026-06-22` comes from in Terraform requests**

The `anthropic-beta` header on a tunnel listing made by the Anthropic Terraform provider, currently in public beta, can draw values from three places. One value, `mcp-tunnels-2026-06-22`, is always sent and needs no configuration. The provider's own `betas` are sent too. Any further values come from an optional list of strings on the data source block, and they are sent in addition to the others. That list is the `betas` argument of the `anthropic_beta_tunnels` data source. The block below sets nothing and still sends `mcp-tunnels-2026-06-22`.

```hcl
data "anthropic_beta_tunnels" "plain" {}
```